**Q: Our Claude Approvals check suddenly stopped passing on pull requests, and nobody touched the policy file. Could a spending cap cause that?**

It can. When Code Review reaches its spend limit, either for your organization or for a repository, a **Claude Approvals** check that needs Claude's review can stop passing. An example is a policy that lowers the approval count only when `claude/code_review = pass`.

You have two remedies: raise the limit or wait for it to reset. An Owner can change Code Review's spend limit at **Organization settings > Usage** (claude.ai/admin-settings/usage): under **Services**, open the **Claude Code Review** row's menu and select **Edit spend limit**. That limit counts a policy's reviews together with Code Review's other reviews.